**Q: How mature is openshell-policy? Which parts should I distrust before adapting it?**

Anthropic describes the openshell-policy quickstart as a reference implementation: a complete, working shape, written to be read and adapted. It was tested only with NVIDIA OpenShell 0.1.2 and its Docker driver.

Two parts have been covered by tests alone. The first is `claude` review mode, which the README says to treat as experimental. The second is the admission check of web tools, MCP servers and listed agents, the step that refuses sessions whose profile doesn't accept those things. It was tested against the SDK's types for the session's resolved agent. Remaining open points are recorded in the quickstart's `ARCHITECTURE.md`.